Two of three egress gateways are upgraded at a flight-deals newsletter, and an eager engineer wants to swap the fare provider's token right away. The token has a percent sign in it, and a colleague flagged it as possibly exposed.

In self-hosted Claude Managed Agents deployments that use the egress gateway, sandbox code could read certain stored values under earlier releases. The affected ones are `environment_variable` credentials whose value contains `%25` or ends in `%2`. The fare token contains `%25`, so it does need replacing, and it remains valid until that happens.

The engineer should hold off until the third gateway is done. These credentials get replaced after every egress gateway has been upgraded, so that the replacement values aren't exposed too. Meanwhile, the engineer can list all credentials matching either pattern.